The full content fallback in the Claude Cookbook's chief of staff notebook (Python) applies when output from Claude Agent SDK plan mode (`permission_mode="plan"`) contains no `<plan>` XML tags. The raw content is then used directly, on the condition that it exceeds 500 characters. This prevents empty plan files while preserving partial information. Here `content` holds the untagged text:

```python
min_fallback_length = 500
if len(content.strip()) > min_fallback_length:
    plan = content.strip()
```